**A daily post nobody reads**

Each morning, Claude posts a digest in the Slack channel of a product launch that wrapped up last month. Karim, a junior copywriter, agrees with his teammates that it's only noise now. He has begun drafting a message to the workspace admin asking for it to be switched off.

He doesn't need the admin. The digest is a Claude Tag routine, a scheduled job that Claude runs in a channel, and any channel member can disable one. Karim sends:

```text
@Claude disable the daily digest job.
```

The prompt works because it names which job to stop. If Karim isn't sure what is scheduled, he can first ask `@Claude what routines do you have set up in this channel?`, or send `@Claude !scheduled` when he is inside a thread.